Suppose a pipeline needs Claude Opus 4.7 to generate 250K tokens in a single response. A synchronous Messages API request cannot deliver that, because its output stops at 128K tokens. The length does fit under the 300K-token limit that Claude Opus 4.7 supports in beta on the Message Batches API. To reach that limit, the developer submits the work as a batch and supplies this beta header:

```text
output-300k-2026-03-24
```